**Decision guide: running Small Business plugin skills with few or no connectors**

Anthropic's Small Business plugin (repository anthropics/knowledge-work-plugins) states in its connector map that every skill works with zero connectors. A "required" connector is needed only for a skill's connected path, and the fallback can always be used. The cases below show what to supply.

**If the skill has no requirement.** `business-pulse` builds from whatever exists or from pasted data. `job-post-builder` is fully standalone. For `contract-review`, uploading the file is the primary mode.

**If a report is wanted.** The connected path of `report-builder` needs any one data source, and the skill is fully functional from a CSV or XLSX upload.

**If the work involves messages or candidates.** "Mail" here means Gmail or Microsoft 365.
- `inbox-manager` requires Gmail or Microsoft 365. Without either, paste or forward the email text.
- `hiring-screener` requires Mail plus Calendar. Without them, upload resumes, and the skill produces drafts for manual send.
- `ticket-deflector` requires a payments connector, a CRM or Mail. With none of the three, paste the text.

**If the work is payroll.** `payroll-prep` requires Gusto or QuickBooks Payroll for its connected path, and it can optionally use a ledger with a write path for the journal post. Its fallback turns an uploaded timesheet into a validated run sheet.

**If the work is stock.** `inventory-planner` requires Shopify or Square, and otherwise it works from a sales and stock CSV.